`find_one_by.slack_channel_id` is an optional string in the `anthropic_beta_claude_tag_slack_channel` data source of the Anthropic Terraform provider (public beta). It takes Slack's identifier for one channel of the workspace given in `slack_workspace_id`, as in the channel object's `slack.channel_id`. It is not the channel object's `id`. With it, `data` holds that channel alone, or nothing when the channel is not set up.

```hcl
data "anthropic_beta_claude_tag_slack_channel" "one" {
  find_one_by = {
    slack_workspace_id = "T0123ABCD"
    slack_channel_id   = "C0456EFGH"
  }
}
```